**A second place where the model ID lives**

Some applications pick the model at the moment they create each session instead of relying on the agent's definition. A migration has to put the new model and its settings there too, since leaving a retired ID in place makes the request fail with a 400 error. The same mechanism also works in the other direction: a supported model supplied at creation stands in for the agent's retired model, for that one session. Claude Managed Agents (beta) calls this a session override.